A developer building a trip-planning assistant on Claude Fable 5.1 tidies the conversation before each request. Her code keeps only the visible text of each reply and sometimes corrects wording in older turns.

With Claude Fable 5.1, the history should be append-only: new turns go on the end and earlier turns stay untouched between requests. Each assistant turn goes back exactly as the Claude API returned it, thinking blocks (the blocks holding the model's thinking) included. The reason is the API's prefix check, which passes a thinking block only while everything before it is unchanged.

In the Python SDK, she stores the whole `content` of the response:

```python
# messages is the conversation list; response is the API's latest reply
messages.append({"role": "assistant", "content": response.content})
```

She also removes the step that rewrites older turns.